A museum's information kiosk answers visitors who are standing in line, asking where the cloakroom is or when the café closes. Since adopting Claude Haiku 5.5, the developer has seen the model reason before some replies and wants the quickest possible answers.

What the developer is seeing is adaptive thinking: Claude Haiku 5.5 determines when and how much to think, and it does so by default. The Claude API has an off switch, which works at `high` effort or below:

```json
"thinking": {"type": "disabled"}
```

Disabling is allowed, but it isn't the better control. The `effort` parameter is the preferred way to trade response quality against speed and cost on Claude Haiku 5.5. For the kiosk, that means leaving adaptive thinking on and adjusting `effort` until the balance of speed and quality suits a queue of visitors.